Research agents that work overnight, hill-climbing evaluation metrics and handing back finished PRs (pull requests) by morning for review, were among the production uses Anthropic described on August 7, 2026. The company behind them was Nuro, and the agents were powered by auto mode in Claude Code, which replaces permission prompts with a classifier check on every tool call. In Anthropic's account, Nuro had the mode running across both its research org and its engineering org.